A support engineer at a software consultancy has a job record from a self-hosted Claude sandbox and a complaint about one particular session. He needs to tell whether the two are connected.

The link is in the `data` field of the `BetaSelfHostedWork` object, which the Claude API (beta) uses to represent a work item in a self-hosted environment. `data` describes the actual work to be performed and is a `BetaSessionWorkData` object with two fields: `type`, whose value is `"session"`, and `id`, the session identifier.

```json
"data": {
  "id": "session_...",
  "type": "session"
}
```

He compares `data.id` with the session in the complaint. The top-level `id` of the object is a different value, the work identifier in the form `work_...`, so it is the nested one that names the session.